**Interrupts and the count of qualifying idles**

An interrupt is a client request that can itself make a Claude Managed Agents (beta) session go idle, which affects how completion is judged when dynamic workflow runs are involved. If a run ended since the last idle that counted, only an idle arriving after the client's next `user.message` or `user.define_outcome` counts toward the work being done. Other client requests that cause an idle have a lighter rule: wait for the next idle. If no run ended in that span, the idle is handled like any other.